Signing in with Claude is a beta capability that Claude Platform on AWS doesn't currently offer. To support it, a developer creates the app in an organization on the first-party Claude API. OAuth authentication is missing from Claude Platform on AWS as well. API requests to the platform authenticate in one of two ways, either with SigV4 or with an API key.